**Memory in Chat**

Memory in Chat lets Claude read and update saved notes during a conversation in Claude Desktop on third-party (3P). In version 20.3155.0 or later, a conversation outside a project uses the user's memory, and a conversation inside a project uses the project's memory. Earlier versions limit memory to conversations inside a project. Claude for Government has that same limit.